An executor drives the browser and produces tool results for Claude's browser use tool, and it is part of the developer's application. The results go back to the Messages API in a `user` message, one `tool_result` per `tool_use` block, each echoing `toolset_name`:

```json
{
  "role": "user",
  "content": [
    {
      "type": "tool_result",
      "tool_use_id": "toolu_01UvHU5cDyTZ2vXKf5wCkPqR",
      "toolset_name": "browser",
      "content": [
        { "type": "text", "text": "link \"Pricing\" [ref_5]" }
      ]
    }
  ]
}
```